# Troubleshooting `claude plugin marketplace add` in Claude Code

The shell command `claude plugin marketplace add <source>` registers a marketplace, a source of plugins for Claude Code. These entries cover results that people often don't expect.

### `Invalid marketplace source format. Try: owner/repo, https://..., or ./path`

Claude Code didn't recognize the text you gave as a source, and the command exited `1`. Rewrite the argument in one of the forms the message suggests.

### A host-and-path address is rejected as a bad `owner/repo`

An address such as `gitlab.example.com/team/plugins` has no scheme, so the add fails as an invalid `owner/repo` shorthand. The message tells you to put `https://` in front or to use a local path.

### The self-hosted repository wasn't cloned

Adding `https://` may not be enough. Any `http://` or `https://` URL that doesn't match a recognized git form becomes a `url` source, which Claude Code fetches as a `marketplace.json`. A self-hosted git host's URL without `.git` is handled that way. Append the suffix to get a clone:

```bash
claude plugin marketplace add https://gitlab.example.com/team/plugins.git
```

### The git host's clone URLs never end in `.git`

AWS CodeCommit is one such host. Skip the `add` command and declare the marketplace as a git entry in the `extraKnownMarketplaces` setting. Claude Code clones a git entry there regardless of whether its URL has the `.git` suffix.

### `Marketplace 'your-marketplace' already on disk — declared in project settings`

This is not a failure. You repeated an add for a marketplace that is already on disk, and the command exited `0`.